**`run_review`, the review runner**

`run_review` is the async function that executes one pass of the Claude Cookbook's scheduled repository reviewer. It iterates over `query` from the Claude Agent SDK for Python, matches the content blocks of each `AssistantMessage` to print text and record tool names, and stores `session_id` and `structured_output` from the final `ResultMessage` in `outcome`, its result container. A condensed version of the loop:

```python
async for message in query(prompt=prompt, options=options):
    match message:
        case AssistantMessage(content=blocks):
            for block in blocks:
                match block:
                    case TextBlock(text=text):
                        print(text.strip())
                    case ToolUseBlock(name=tool_name):
                        outcome.tools_attempted.append(tool_name)
        case ResultMessage() as result:
            outcome.session_id = result.session_id
            if isinstance(result.structured_output, dict):
                outcome.payload = result.structured_output
```